Thirty years of legal comparison is the history that one Claude marketplace listing gives for the engine behind its document redlines. By the listing's own account, the engine works from rules and catches every change, whether in text, tables, headers, footnotes, or other parts of a document. These claims come from Litera and describe the comparison engine used by its connector for Claude.